**Check your platform and target before swapping buckets**

Two questions decide whether you can start an Enterprise Frontier Safeguards (beta) bucket change yourself. Is the new bucket on Google Cloud Storage while the current one is on Amazon S3? Anthropic limits how many buckets you can have, so that move needs a conversation first. Does your organization run on Claude Platform on AWS? Then every bucket change does. In both situations, the people to reach are your Anthropic account team.